**Adapting Linked billing samples to your own app**

Sample code for Linked billing, which charges Claude API requests to a customer's Claude organization and is in beta, ships with a client ID and a redirect URI that are only examples. A developer swaps in the ones belonging to their own OAuth app, whether the sample uses an SDK, the CLI, cURL or a request to `auth.claude.com`. The place to find both is the Claude Console, on the page for that app.